**Q: Didn't Claude already show live views of connected tools before November 2026? I thought interactive connectors were older than that.**

They are older. Anthropic launched interactive connectors earlier in 2026, and that first version brought a small live view of a tool into Claude. The November 10, 2026 update extended the feature rather than introducing it. After that update, where a connector supports it, the whole tool can open next to the conversation or expand to full screen, and the user can ask Claude to make changes directly in it. The main difference is scope: a small live view at first, and the whole tool beside the chat later.